Before the next forecasting run, a research librarian has to work out which papers are still missing from the team's folder. The place to look is the end of the trial's analysis document. In the Clinical Trial Forecast skill, part of the anthropics/life-sciences GitHub repository, the `trial_checklist_condense` prompt tells Claude to close that document, `analysis_markdown`, with three sections after the worker-group narratives:

1. "Key facts": 8-15 one-line facts with citations
2. "Gaps and paper requests"
3. "Adjacent findings"

The librarian goes to "Gaps and paper requests". A colleague wanting a quick, cited overview of the trial reads "Key facts", where citations are to be kept exactly as written in the underlying item files. All three sections count toward the document's 2,500-word limit. The prompt also asks for separate `key_facts` and `gaps` lists.